# How to rewrite a Managed Agents system prompt without overwriting a colleague's edit

These steps change the system prompt and description of an agent in Claude Managed Agents (beta) through the Claude API, using curl.

**1. Find the current version.** Every create or retrieve response for an agent includes a `version` number. Note it, along with the agent's `id`.

**2. Prepare the text.** The `system` field holds the system prompt and accepts up to 400,000 bytes of UTF-8 text. The `description` field has a maximum length of 2048. Leave either one out to keep what is stored. An empty string or null erases it.

**3. Send the request.** Update Agent is a POST to `/v1/agents/{agent_id}`, with the agent's identifier in the path:

```bash
curl https://api.anthropic.com/v1/agents/$AGENT_ID \
    -H 'Content-Type: application/json' \
    -H 'anthropic-version: 2026-10-21' \
    -H 'anthropic-beta: managed-agents-2026-04-01' \
    -H "Authorization: Bearer $ANTHROPIC_API_KEY" \
    -d '{
          "description": "updated",
          "system": "You are a general-purpose agent that can research, write code, run commands, and use connected tools to complete the user'\''s task end to end.",
          "version": 1
        }'
```

An `anthropic-workspace-id` header is also accepted and is optional.

**4. Read the outcome.** On success the endpoint returns the agent as a `BetaManagedAgentsAgent` object. When the `version` you supplied differs from the version the server currently holds, the request fails, which is how concurrent overwrites are prevented. Retrieve the agent again, look at what changed, and resend with the version from that response.

The `version` value is an int32 and must be 1 or higher. It is optional, and a request without it applies the update unconditionally, with no comparison at all.